Ending a connection in Linked billing (beta) severs the tie between a customer's Claude organization and the developer's user profile for that customer. It usually happens in one of three ways: the customer unlinks the app, an Admin of the developer's organization unlinks the customer in the Claude Console, or the developer's back end ends it through the API. Less common causes exist too. Once it has ended, the Claude API refuses requests billed to that customer.